**Why do long agent runs on the Claude API get expensive so much faster than short ones? The cost curve bends upward.**

The bend comes from how an agentic task is sent. Every request carries the whole conversation so far: the system prompt, the tool definitions and each earlier turn. Turn 30 therefore includes turns 1 through 29 as input, while turn 3 includes only two predecessors. Adding up those growing requests gives a total cost that rises with roughly the square of the turn count. As an illustration with equal-sized turns, 5 requests send 15 turns' worth of content in total, and 50 requests send 1,275. Prompt caching lowers the price of the repeated part, though the history still travels with each request.